**I edited CLAUDE.md halfway through a Claude Code session, and Claude carried on as if nothing had changed. Bug?**

That's expected behavior. Claude Code reads `CLAUDE.md`, your project's markdown instruction file, at session start, and it does not re-read the file from disk on each turn. A mid-session edit gets picked up the next time you do one of two things:

- run the `/compact` command
- open the file via `/memory`

If you do neither, the change takes effect in your next session. To have the new text apply in your current session, open the file through `/memory` or run `/compact`.